**Handover letter to the next administrator of our Claude Console organization**

Sam,

Here is how I have been running things through the Claude Admin API, which manages members, invites, workspaces and API keys in code.

Never assume a removal worked. When a request that takes access away fails, the access is still there. My offboarding job uses the Python SDK and logs the returned ID:

```python
import anthropic

client = anthropic.Anthropic()
removed_user = client.organization.users.remove("user_01WxYzAbCdEfGhJkMnPqRsTu")
print(f"id: {removed_user.id}")
```

It runs with an `org:admin` access token in `ANTHROPIC_AUTH_TOKEN` and with `ANTHROPIC_API_KEY` unset. If that log line is missing, treat the person as still having access.

On a regular schedule I review member roles and permissions, delete pending invites nobody needs, and archive workspaces that have gone unused. For API keys, I watch usage, look at `expires_at` on each one (`null` means no expiration), and rotate periodically. Please keep names and descriptions on keys and workspaces meaningful, since those reviews depend on them.

Three other APIs answer the questions you will hear most:

- When a team asks about its ceiling, the Rate Limits API reads the limits configured for the organization and each workspace. It can also set workspace rate limits. If we ever move to Claude Models on Google Cloud (Anthropic managed), the endpoints listed there are the reads: `GET /v1/organizations/rate_limits` and `GET /v1/organizations/workspaces/{workspace_id}/rate_limits`.
- When engineering leads ask whether Claude Code is catching on, the Claude Code Analytics API reports on adoption and developer productivity.
- Organization webhooks let us register endpoints that receive events about enforcement actions on our organization's user profiles.

Dana